**Raising or removing the budget: what it resumes**

Raising or removing the budget of a Claude Managed Agents session (beta) resumes the dynamic workflow runs that the budget paused. Each of them gets a `workflow_run.status_running`, including a run that had no thread at work. The session goes back to `running`, unless a call is waiting on your client. The change isn't a dependable way to restart a run that your interrupt paused. For such a run, send a `user.message` that asks the agent to resume. The budget's amount is in cents, so "500" is $5.